**Q: I assumed `IBOAdmin` would be how I make new breakout rooms and set their options, since "admin" sounds like it does everything. Is that how the Zoom Windows Meeting SDK works?**

No. Those tasks belong to a different role, Creator, whose interface is `IBOCreator`. In the Zoom Windows Meeting SDK, the Creator role creates and modifies breakout rooms, configures their settings and preassigns users. Admin (`IBOAdmin`) deals with rooms that are running.

The Zoom plugin's breakout rooms guide, in Anthropic's `knowledge-work-plugins` repository, says the host receives the Creator role, and its typical co-host combination of Admin + Data does not include it. With an `IBOCreator*` named `creator` in hand, the guide creates a single room this way:

```cpp
bool success = creator->CreateBO(L"Discussion Room 1");
```